**Annotated script: a research agent in one shell command**

The script below uses Anthropic's `ant` CLI to create a Managed Agents agent on `claude-opus-5-6` and store its ID. Agents are a beta resource, and the `beta:` prefix makes `ant` send the right `anthropic-beta` header.

```sh
AGENT_ID=$(ant beta:agents create --transform id -r <<'YAML'
name: Research Agent
model: claude-opus-5-6
system: |
  You are a research assistant. Cite sources for every claim.
tools:
  - type: agent_toolset_20260401
    default_config: {permission_policy: {type: auto}}
    configs:
      - {name: web_fetch, enabled: true}
      - {name: web_search, enabled: true}
YAML
)
ant beta:agents retrieve --agent-id "$AGENT_ID"
```

`--transform id -r`: the path `id` picks one field out of the response, and `-r` (long form `--raw-output`) prints that string without quotes, as `jq` would. The variable ends up holding a plain ID that the second command can use.

`<<'YAML'`: this opens a heredoc, a block of inline text that the shell passes on stdin until the closing `YAML` line. Because the delimiter is quoted, the shell expands nothing inside the block, so a `$` in the prompt would reach `ant` unchanged.

`name`, `model`, `system`, `tools`: together they define the whole agent, so no input flags are needed. The `|` after `system:` begins a multi-line block.

`type: agent_toolset_20260401`: this entry adds the built-in toolset. Its `default_config` sets `permission_policy` to `{type: auto}`, and its `configs:` list holds settings for individual tools by name.

`web_fetch` and `web_search`: both are enabled only because research requires the web. When reusing the script for an agent that has no such need, change both lines to `enabled: false`.